# Test plan: verifying a deny policy on Claude Platform on AWS

Claude Platform on AWS checks each API route against an AWS IAM action in the `aws-external-anthropic` namespace. The test role here is allowed every action and then denied two wildcards, `aws-external-anthropic:Create*` and `aws-external-anthropic:Delete*`. Each row gives the outcome to expect.

| Request | Action | Expected |
| --- | --- | --- |
| `POST /v1/skills` | `CreateSkill` | Blocked |
| `DELETE /v1/skills/{id}` | `DeleteSkill` | Blocked |
| `POST /v1/skills/{id}/versions` | `UpdateSkill` | Allowed |
| `DELETE /v1/skills/{id}/versions/{version}` | `UpdateSkill` | Allowed |
| `GET /v1/skills` | `ListSkills` | Allowed |
| `GET /v1/skills/{id}/versions/{version}/content` | `GetSkill` | Allowed |
| `GET /v1/agents` | `ListAgents` | Allowed |
| `GET /v1/agents/{id}/versions` | `GetAgent` | Allowed |
| `POST /v1/sessions` | `CreateSession` | Blocked |
| `DELETE /v1/sessions/{id}` | `DeleteSession` | Blocked |
| `POST /v1/sessions/{id}/archive` | `ArchiveSession` | Allowed |

Some routes need no row of their own because they share an action with one above. `GET /v1/skills/{id}`, `GET /v1/skills/{id}/versions` and `GET /v1/skills/{id}/versions/{version}` use `GetSkill`, the action that also hands over skill bytes. `GET /v1/agents/{id}` uses `GetAgent`.

For a second run, tighten the policy. Adding `UpdateSkill` to the deny list should turn both version rows to Blocked, which closes all writes under `/v1/skills`. Adding `ArchiveSession` and `UpdateSession` completes the set of four session write actions and closes all writes under `/v1/sessions`.

One path lies outside that set. `ProcessEnvironmentWork` is the action meant for self-hosted environment workers, and a principal holding it can still stop a session running in a self-hosted environment.